**I'm new to the claude-for-legal commercial contracts plugin. Which kinds of requests is its customize skill supposed to handle? I never know what wording to use.**

The description of the `customize` skill in Anthropic's commercial-legal plugin lists the wordings it is meant for: "change my [thing]", "update my profile", "edit my playbook", "tune my config", and simply "customize". All of them signal the same wish, which is to adjust something in the practice profile, the stored record of how your contracts team works. You can also call the skill directly by typing `/commercial-legal:customize`. Things it can adjust include risk posture, escalation contacts, playbook positions, NDA triage preferences, house style, review preferences and matter workspace paths.